**Q: My coworker can add a connector from our Slack channel's Configure page for Claude Tag, but I only see the list of existing ones. Is my view broken?**

Your view is working as designed. On a channel's Configure page, the option to add a connector appears only for people who can manage Claude's setup, either for that channel or for the whole organization. Channel managers count, since they can manage setup for the channels assigned to them.

Everyone else in the channel sees the channel's connectors on the Configure page but can't add one. Your coworker has one of those management rights and you don't, so ask them, a channel manager for that channel, or someone who manages Claude Tag for the organization.